**The `mcp-tunnel` Secret remembers the tunnel ID**

The `mcp-tunnel` Secret stores the ID of the tunnel a Helm release is attached to, and the chart's setup component reuses that stored ID whenever it re-runs. This makes it safe to upgrade a Claude Platform MCP tunnel (research preview) from chart 1.x with `tunnel.id` left unset. Filling in `tunnel.id`, where chart 2.0.0 places the ID, is still worthwhile: `values.yaml` then remains an accurate record of the deployment.